Patrons of a public library's research chatbot occasionally get no answer at all, and the C# logs show neither a second attempt nor a second model. Each of those responses ended with `StopReason` equal to `"refusal"`.

This is how the Claude API behaves by default. A refused request simply stops, because refusal fallbacks, which pass a declined request to another model, are opt-in.

The Anthropic C# SDK has two ways to opt in. One is the server-side `Fallbacks` request parameter on the beta messages call, documented only for the Claude API and Claude Models on Google Cloud (Anthropic managed):

```csharp
Fallbacks = new Default(),
Betas = ["server-side-fallback-2026-07-01"],
```

The other is a `BetaRefusalFallbackHandler` (namespace `Anthropic.Helpers`) placed in the client's `Handlers`, which is the route on other platforms. A `claude-sonnet-5-5` request that sends `between_tools` can't use that handler.